**Working folder for an incident postmortem in Claude Cowork**

The working folder is the single folder that holds the files Claude uses for an incident postmortem in Claude Cowork: your customer-postmortem template, an export of the war room and the ticket CSV. You give Claude access to it in the Claude desktop app. Claude reads the template from there and writes the draft back to the same place. Creating a project from the folder keeps the template attached. An example layout:

```
Support / Incidents / INC-4417
  customer-postmortem-template.md
  tickets-2026-04-24.csv
  war-room-export.txt
```